Save `forward-proxy-ca.crt` in an empty directory when you prepare MCP tunnel images for a TLS-intercepting forward proxy in Claude Enterprise. The file holds the forward proxy's certificate authority (CA) certificate, taken from your network team's copy, in PEM format. Two things must stay out of it: any private key, and any other CA. The Dockerfile that you write next goes in the same directory.